**C# v13 migration: I fixed all my `Type` checks, so why does the memory tool's `Command` still need edits?**

Not every union in the Anthropic C# SDK is told apart by `Type`. A union class holds one of several variants, and a few of them use `Name` or `Command` to say which. In v13 those properties make the same move as a union's `Type`, from `JsonElement` to `ApiEnum<string, T>`, where `T` is an enum with a member per variant. `BetaMemoryTool20250818Command.Command` is one example, so search for `Name` and `Command` checks on unions too.

Watch for overcorrection as well. Variant classes are excluded from the change: `TextBlock.Type`, for instance, is still a `JsonElement` in v13.